Claude Code, Anthropic's AI coding agent, is available in several places. It is built into Claude Desktop under the Code tab, and it also comes as a VS Code extension, a JetBrains plugin and a terminal CLI (command-line interface). All of these offer the same agent. The launch email in the Claude Code communications kit mentions the editor and terminal options in a postscript for readers who prefer them.